**Does the `web-fetch` subagent go through all the auto mode checks even for domains I've allowed?**

Not necessarily. In Claude Code auto mode, a classifier model normally checks a subagent at spawn time, on each action, and when it finishes. For the `web-fetch` subagent, Claude Code can skip the first two checks when your `WebFetch(domain:...)` allow rules or the preapproved domains cover every URL in its task.

In that case the subagent starts in `dontAsk` mode, which denies calls that would otherwise prompt, so any other fetch that needs approval is denied. The third check still runs: the classifier reviews the subagent's work and final report before the parent reads the report.